Lucía writes the prompt that turns customer voicemail transcripts into short summaries for a plumbing company. She tests it by pasting in one transcript at a time and jotting impressions in a spreadsheet, and odd calls still produce poor summaries that surprise her.

The Evaluation tool for prompts addresses this kind of work. As described in the evaluation of the Claude Cookbook guide on retrieval augmented generation (published July 2, 2024), it helps developers find edge cases where a prompt performs poorly, rate individual results, check for consistent performance across inputs, and review results to spot patterns for improvement. The goal is more robust and reliable AI applications.

With it, Lucía reviews results for varied transcripts, including rambling and very short calls, and rates each summary. If the low ratings cluster around one type of call, she revises the prompt for that pattern.